`onSmartSummaryStateSupportedButDisabled` is the Zoom Meeting SDK for Windows callback for a meeting where Smart Summary, the AI-generated meeting summary feature, is supported but needs to be enabled. It passes an `IMeetingEnableSmartSummaryHandler*`. When `IsForRequest()` returns false, the current user can enable the feature directly with `EnableSmartSummary()`. The Zoom plugin's example in Anthropic's knowledge-work-plugins repository treats a true value as a request from another user, which the host should decide on.

```cpp
void onSmartSummaryStateSupportedButDisabled(
    IMeetingEnableSmartSummaryHandler* handler) override 
{
    if (handler) {
        if (handler->IsForRequest()) {
            // This is a request from another user
            // Host should decide whether to enable
        } else {
            handler->EnableSmartSummary();
        }
    }
}
```